Plain language comes first, the numbers follow, and code is left until last: that is the order set for the chapter of a Clinical Trial Forecast report that covers the simulation. The ordering is an instruction to the simulation-building agent in the skill's simulation brief, `prompts/sim_brief.md`, in the anthropics/life-sciences GitHub repository. The chapter is delivered in the same directory as the parameter sheet `params.json`, under the name `sim_report.md`.